The Zoom classic OAuth scopes `webinar:write` and `webinar:write:admin` are associated with the APIs that manage the webinar itself and its live stream: Create a webinar, Update a webinar, Delete a webinar, Update webinar status, Create a webinar template, Create webinar's invite links, Update a live stream, Update live stream status and Delete a live webinar message. The classic scopes reference in the partner-built Zoom plugin, part of Anthropic's knowledge-work-plugins repository, lists all nine under each scope.